Custom logging around tool calls, running a tool only when some condition holds, and waiting for a person to approve a call are needs that change how a Go program should handle tool use on the Claude API. The default recommendation is the SDK's beta tool runner, which automates the conversation. These needs call for a manual tool loop instead.